**Q: I keep seeing types like `BrowserFindConfig` in the Claude Messages API reference. What are those `Config` objects for?**

They are per-action config overrides: each object holds the overrides for one action in the browser toolset. Four of them map to actions as follows:

- `BrowserFindConfig` holds the overrides for `find`.
- `BrowserFormInputConfig` holds the overrides for `form_input`.
- `BrowserGetPageTextConfig` holds the overrides for `get_page_text`.
- `BrowserHoldKeyConfig` holds the overrides for `hold_key`.

These are separate types from an action's input object. For example, the `find` action has `BrowserFindConfig` for its config overrides and `BrowserFindInput` for a call's `query` and `tab_id`. Other browser actions, such as `close_tab` and `hover`, have config objects of their own.